# Worked example: a Claude Code plugin eval case with a failing MCP tool

Suppose a plugin looks up tickets through an MCP server called `tracker`, and you want `claude plugin eval` to test how Claude copes when the lookup fails.

**Mock the tool.** A file named `<tool>.md` under `mocks/<server>/` answers one tool, and its body becomes the tool result. The body can use `{{input.<field>}}` and `{{file:fixtures/<name>}}` substitutions. The suite already has `mocks/tracker/get_ticket.md`. A case's own `mocks/` directory has the same layout and overrides the suite's mocks file by file, so only this file needs replacing:

```markdown
---
error: true
---
Ticket {{input.id}} could not be loaded.
```

No `type` is given, so the default `fixed` applies and the body is returned as written. The `error` key, `false` by default and valid only for `fixed`, delivers it as a tool error. A `type: agent` mock would instead hand the body to the judge model as instructions for playing the server, with earlier calls as history and an optional `abort_when` limiting when it may abort.

**Grade the recovery.** List the graders (pass/fail checks) in `case.yaml`:

```yaml
schema_version: "1.1"
name: ticket-lookup-fails
graders:
  - name: skill-then-search
    type: tool_order
    before: Skill
    after: Grep
  - name: matches-reference
    type: baseline
    baseline_file: reference.jsonl
    criteria: Reports the failed lookup and suggests a next step.
```

The `tool_order` grader passes only if both tools were called and the first `Skill` call came before the first `Grep` call. Either side also accepts `{ tool, input_match }`. The `baseline` grader passes when a judge finds that the run meets the criteria at least as well as `reference.jsonl`, a transcript that must sit in the case directory.